**Q: Does an Enterprise Admin API key unlock every admin API automatically?**

Not automatically. An Enterprise Admin API key manages a Claude Enterprise organization, the kind for using Claude apps such as claude.ai, through the APIs that the key's scopes cover. The scopes define the key's reach, so what a script can do with the key depends on which scopes it has.

When preparing a key, list the APIs your program will call and make sure the key's scopes cover them. Also take care not to confuse it with a Console Admin API key. That is a different credential, which manages a Claude Console organization, the kind for building with the Claude API.